Two model migrations in Anthropic's support-desk evaluation ended with cheaper tickets after the same cleanup step, though accuracy moved in only one. Claude Opus 5, replacing Claude Opus 4.8, gained accuracy beyond the noise and beat its own cost with uncleaned prompts. Claude Sonnet 5, replacing Claude Sonnet 4.6, kept the same accuracy at a lower cost per ticket. The step in both cases was the prompt audit, available in Claude Code as `/claude-api prompt-audit`, which reports text written for another model.